**Q: I'd love an agent that does long, in-depth research on my industry, but I don't want to spend weeks building infrastructure. What does the claude-api skill offer here?**

In a tool where the claude-api skill is available, ask Claude: "Build a deep research agent for my industry." Claude then walks you through configuring Claude Managed Agents for the job. Anthropic says this route makes long-running research a matter of a few prompts instead of a custom project. If you use Claude Code, the same onboarding can be started directly with this command:

```
/claude-api managed-agents-onboard
```